**Turning automatic checks on and off**

A neuroscience lecturer hears from a colleague that Claude rechecks its analyses by itself, yet nothing like that happens in his own Claude Science chats. He suspects a broken setup.

Nothing is broken. Auto-review, which has Claude check its work after an analysis in which it ran code, is off by default. He can go to claude.ai/science and turn on **Auto-review**. He can also turn it on or off from **Reviewer settings**, the icon beside **Review** in the chat's activity panel. On Team and Enterprise plans, an Owner needs to allow auto-review first.

Each review, and any fix that follows, counts toward his usage, including usage credits, so usage goes down faster. If he leaves auto-review off, or has no access to it, he can still run the Reviewer on demand.